Claude Tag's review findings are the results it posts in a Slack thread after checking documents against a checklist or policy. Read them before you act on them, and scale the care you take to what is at stake in the decision. When a particular finding needs verifying, reply in that same thread and ask Claude to show its work, so you can see how it reached the call.